A freelance developer named Priya has finished configuring a chat bot for a client's design studio and wants to try it herself. She needs to add it to her account and see it answer a message.

The Zoom plugin's chatbot setup example, part of Anthropic's knowledge-work-plugins repository, installs a Team Chat bot for testing from the **Local Test** page in Zoom Marketplace. On that page Priya clicks **Add App Now** and then **Allow**. Next she opens Zoom Team Chat and, in any channel, types the bot's slash command followed by `help`. A slash command is the command configured for the bot under Team Chat Subscription, and the example uses `/mybot`, so the message is:

```
/mybot help
```

The bot should respond with its help message. In the sample bot, that message lists the commands `help`, `ping` and `demo`.